A blank rectangle where an MCP app widget should be, with nothing rendering at all, points to a blocked CDN `import` of the ext-apps package, whose transitive SDK fetches do not get through the widget's sandboxed iframe. That is the diagnosis in the `build-mcp-app` skill of Anthropic's `mcp-server-dev` plugin. Its fix, detailed in the reference file `iframe-sandbox.md`, is to inline the `ext-apps/app-with-deps` bundle.